**Long server-tool turns on the synchronous Claude Messages API keep coming back paused. Would a batch pause at the same point?**

It may get further. Server tools such as web search and code execution run inside a server-side agentic loop, and `stop_reason: "pause_turn"` signals that the loop returned before completing the turn. The Message Batches API runs that same loop, but a batch request has no open connection to keep alive. For that reason, the batch loop can go through more iterations within one turn than a synchronous request can before it pauses.

Pauses remain possible in batches, so your result handling should still look for `pause_turn` and continue any turn that carries it.